**Designing loading states for a Claude Sonnet 5.6 chat screen: which parts come late?**

*I'm a front-end dev new to the Claude API. Our backend streams with `display: "summarized"`. What should I mock up?*

Plan for a quiet stretch first. While Claude Sonnet 5.6 reasons, no text comes through for that thinking block. When the reasoning ends, the summary of it shows up in `thinking_delta` events, which are the stream events that carry thinking text. Claude Opus 5.6 follows the same pattern.

Only the summary is held back. Everything else in the response streams the way it normally would, and that includes progress updates, which come in thinking blocks of their own (a block holds either reasoning or one progress update). A sensible mockup has a textless waiting state, a summary area that fills in afterward, and an answer area that streams as usual.